To keep a dashboard quiet, Jun refreshes it only when a timestamp moves. He works for a video analytics company and monitors its encryption keys and storage buckets for Claude on Google Cloud's Agent Platform. He wants to know what that shortcut would miss.

The timestamp is `updated_at` in the `BetaGoogleManagedProjectDataControls` object, returned by the Claude API's beta endpoint `GET /v1/organizations/providers/google/projects/{project_number}/data_controls` (header `anthropic-beta: google-managed-data-controls-2026-09-01`, for a project his organization has proved it owns). It is the RFC 3339 time when an update last changed a control or a region's status last changed.

Three events do not count: a region that starts or stops reading `suspended` (Anthropic has withdrawn or paused its approval), a change to `last_checked_at` alone, and the removal of a retired key or bucket entry. To catch a suspension, Jun must read each region's status `type` on every poll.